# FAQ: actions that send no Managed Agents webhook

Claude Managed Agents webhooks (beta) report major state changes. Several actions look as though they should trigger one and do not.

**I updated an agent. Where is `agent.updated`?**
The event requires a newly published agent version, and an update that creates none is silent. It belongs with `agent.created`, `agent.archived` and `agent.deleted`, which follow agent resources in the workspace. None of these are the agent events seen on a session's event stream.

**I ran a deployment by hand. Why were there no run events?**
`deployment_run.started`, `deployment_run.succeeded` and `deployment_run.failed` come from scheduled runs alone. Manual runs emit none of them. For a scheduled run, the succeeded or failed event repeats the run ID in `data.id` from the started event.

**My subagent finished. Why was there no `session.thread_terminated`?**
In a multiagent session, a subagent that completes its task moves to `idle`. Termination is normal for two other kinds of thread: an advisor thread ends when the consultation completes, and the threads of a workflow run end when the server archives them, which happens by the end of the run.

**I saved an environment and nothing arrived.**
`environment.updated` needs at least one changed field. A no-op update sends nothing.

**I archived an environment twice and got one event.**
That is expected. `environment.archived` is not repeated for an environment that is already archived. Deleting that archived environment still sends `environment.deleted`.

**Can I watch an environment's work items through webhooks?**
No. Work items emit no webhook events. The environment family is limited to `environment.created`, `environment.updated`, `environment.archived` and `environment.deleted`.